# Deciding which optional browser members to enable

The browser use tool (`browser_toolset_20260801`) on the Claude API offers its member tools according to an `enabled` flag in the entry's `configs` object. The flag is `true` by default everywhere except on four optional members. Turn one on only if two things hold: your executor, the code that runs calls in your browser, implements it, and the task needs it.

**Does the task need console or network logs?** `read_console` and `read_network` start disabled because some browser automation stacks cannot supply those logs, and because they let more page-controlled content reach Claude. Check that your stack produces the logs before enabling either one.

**Does the task need to attach a file to a form?** `file_upload` starts disabled because it broadens what a manipulated page could get Claude to do. Choose its input by deployment. If the executor can read your application's files directly, `paths` on the executor's filesystem work. If it cannot, stage the files and use `document_ids`, identifiers whose meaning your application defines. Limit either kind to files staged for the current task. Before enabling, confirm that the executor resolves every path through symlinks and `..` segments and rejects anything outside a dedicated, allowlisted upload directory. Without that check, a malicious page could steer any readable file to a site it controls.

**Does the task need to run script?** `javascript_exec` is off for the same manipulation reason. Its code holds the page's full privileges, which cover cookies, storage, and same-origin requests. If the session holds credentials, leave it off. Otherwise keep your domain allowlist in force, log the emitted code, and handle the returned value as untrusted input.

Enabling is one `configs` key per member:

```json
{
  "type": "browser_toolset_20260801",
  "configs": { "file_upload": { "enabled": true } }
}
```